**How old subagent and background worktrees get removed**

Git worktrees that Claude Code's subagents and background sessions leave behind are cleared by a sweep that runs periodically. Sending a `--worktree` session to the background puts its worktree in the same category, so it becomes eligible for removal too. The sweep skips certain worktrees, for example ones with untracked files. For the rest, age decides: a worktree can go once it is older than the value of your `cleanupPeriodDays` setting.